A contractor labeling agent mistakes gets an ordinary two-car collision claim. The customer once let the policy lapse by missing payments, and the agent treated both that lapse and the police report question as fraud signals. She needs to mark each call right or wrong under desk_agent, the auto claims eval in the anthropics/claude-cookbooks repository.

Step 9.9 of the eval's fictional Acme Insurance manual rules out both. The police report indicator applies only to theft, vandalism and hit-and-run losses, so it has no place on a collision that was none of those. Financial distress is scored only on what its row in the section 5.1 fraud table names, and the manual says outright that a lapse for non-payment is not a financial distress indicator. She marks both of the agent's calls as errors.